The Anthropic account team is the fallback for obtaining a second organization when a company on Claude Platform keeps protected health information (PHI) out of Enterprise Frontier Safeguards (EFS). That organization carries customer traffic without PHI. The first route is the Verification Portal: if it offers an organization for customer use, create or link the second organization there. Once the terms are accepted, set up EFS and onboard customers in the second organization.